A container of at least 1280x720 is what Zoom SDK video needs for 720p; anything smaller is a possible reason the video scales down. Missing sound or a missing picture points elsewhere, to a permission that may have been denied, so the app should ask for microphone and camera access ahead of the join. This advice comes from the common issues table in "SDK Logs & Troubleshooting", which the Zoom plugin in Anthropic's knowledge-work-plugins repository includes.